The on-demand file access that Agent Skills provide on Claude Platform means Claude reads only the files the current task needs. A Skill, which is a directory of instructions and reference material, might contain dozens of reference files. When a task needs nothing but the sales schema, Claude loads that single file. Every other file remains on the filesystem and costs zero tokens.